To override the configuration of one memory tool in Claude Managed Agents on Amazon Bedrock, a developer supplies an entry that identifies the tool in its `name` field. No more than one entry per tool is allowed. The entry may leave out `type`, as this one does:

```json
{
  "name": "memory_append"
}
```

A `type` that is supplied has to carry the same value as `name`. The object for such an entry is `BetaManagedAgentsMemoryToolConfigParams`.